Kwame typed "make a bot that answers engineering questions" and then stopped, sensing the request said too little about what his colleagues really ask. Scrolling the help channel, he saw three patterns: how to do something, who is responsible for something, and why a number changed.

For an internal "ask anything" agent in Claude Cowork, the prompt works well with one example of each type: a how-to, an ownership lookup and a metric why.

```
Build an internal "ask anything" agent for engineers. When someone asks "how do I get a staging API key," "what owns the orders table," or "why did deploys slow down last month," find the answer across our systems, cite the source, and tell them who to ask if you're not sure. Get one good answer first, then turn it into a shared skill.
```

Together, the three examples cover the question types engineers actually ask.